**Q: My understanding is that in Anthropic's `commerce-agents` merchant agent, marking a staged change as approved is done by my host code. Have I got that right?**

Yes. Every merchant write is staged until a person approves it, and the approval mark is host code writing `state.approved_change_ids`, where `state` is the `MerchantSessionState` kept for the session. That approval gate is one of several. The others are fencing, provenance, guardrails and memory validation. All of these gates live in the `merchant_agent` and `commerce_common` packages, and `docs/safety.md` lists them.